A junior in-house lawyer is about to add his company's Thomson Reuters legal assistant to Claude and asks whether clicking the link binds only him or the whole company. For the CoCounsel Legal connector, it reaches the organization. By installing, enabling, or using the connector, a user accepts its terms for their organization, and anyone who does not accept them must not use it.

Two documents govern use of the connector. The first, called the "Agreement," is the organization's agreement with Thomson Reuters for CoCounsel Legal. The second, called the "Usage Terms," consists of the terms on the connector's listing page in the Claude marketplace. Since any one of the three actions counts as acceptance, the lawyer has reason to read the Usage Terms alongside the Agreement before he installs the connector.